**A 30% drop in HR support tickets**

HR support tickets fell by 30% at one company after it switched on an AI assistant, by that company's account as given in an Anthropic customer case study. The assistant runs on Claude and is provided by Fountain, the frontline workforce management platform of which the company is a customer.